A 3D-print farm's scheduling agent saved a printer-cloud token inside its note on machine setup, and the note is still in daily use. The developer wants the token wiped from the latest snapshot.

In Claude Managed Agents, that note is a memory in a memory store (beta), and each change to it creates an immutable memory version. Redaction scrubs content from historical versions only. The version that is the current head of a live memory cannot be redacted, so a clean version has to be written first, or the memory deleted. In Python, with `store` as the store and `mem` as the memory:

```python
client.beta.memory_stores.memories.update(
    mem.id,
    memory_store_id=store.id,
    content="Printer setup notes, token removed.",
)
versions = client.beta.memory_stores.memory_versions.list(
    store.id,
    memory_id=mem.id,
)
version_id = versions.data[1].id
client.beta.memory_stores.memory_versions.redact(
    version_id,
    memory_store_id=store.id,
)
```

Versions are listed newest first, so index 1 is the former head that still holds the token.